The asset-comps writing style guide in Anthropic's anthropics/life-sciences repository requires links to specific pages rather than homepages. A ClinicalTrials.gov link goes directly to the study page with its NCT number, and a PubMed link uses the PubMed ID (PMID):

```
https://clinicaltrials.gov/study/<NCT ID>
https://pubmed.ncbi.nlm.nih.gov/<PMID>/
```

DOI redirects are avoided when a PubMed ID is available. For company materials, the link points to the particular press release or presentation; the guide marks a bare company address as bad because it requires navigation.